# Decision guide: getting the answer you need from `anthropic_rbac_roles`

The `anthropic_rbac_roles` data source of the Anthropic Terraform provider fetches RBAC (role-based access control) Roles into a read-only list called `items`. The questions below match common needs to the argument or attribute that serves them.

**Do you need every role or only a limited number?** For the full list, omit `max_items` or set it to 0, since either choice fetches all items. To impose a ceiling, give it a number. It is the data source's sole argument, and it is optional. This block fetches at most 10 items:

```hcl
data "anthropic_rbac_roles" "limited" {
  max_items = 10
}
```

**Do you need to know how old a role is?** Read `created_at`, which records when the RBAC Role was created.

**Is the question when a role last changed?** Use `updated_at`, the time of the role's last update. Both timestamps are strings in RFC 3339 datetime format, so the same parsing applies to each.

```hcl
output "role_dates" {
  value = [
    for role in data.anthropic_rbac_roles.limited.items : {
      id         = role.id
      created_at = role.created_at
      updated_at = role.updated_at
    }
  ]
}
```

**Are you deciding whether your administrators can edit or remove a role?** Look at the role's `source` attribute. According to the provider's documentation, a `custom` role can be changed and deleted by the organization's administrators. A `built_in` role is provisioned by Anthropic, and those administrators cannot change or delete it. Do not assume that any role outside `built_in` is `custom`, because more values of `type` may be added.